After moving from neuroscience into immunology, a postdoc types his exact experimental idea into PubMed, finds four papers and wonders what he is missing. The literature search strategy in Skill 9, the Meta-Framework that runs the complete workflow of the scientific-problem-selection skill in Anthropic's bio-research plugin, has five parts, and his query covered only the second.

He should start broad, with an overview of the field. Next he gets specific, searching on his exact approach. He then looks adjacent, at related systems and methods. The fourth part is to find benchmarks, which answer the question "what's state-of-art?" The last is to identify competition by asking "who else is doing this?" The strategy serves the PubMed searches made throughout the workflow, whose purposes include finding precedents, checking technical feasibility and gauging competition.